Tomás, a data analyst, wrote instructions for cleaning survey exports and saved them as a Claude Code skill, a `SKILL.md` file that Claude uses when it is relevant. He types "tidy up this spreadsheet dump", and Claude improvises its own approach and ignores his procedure.

Three checks come first when Claude Code doesn't use a skill as expected. He should read the skill's description and confirm that it includes keywords users would naturally say. His says "normalize tabular respondent data", which nobody on his team says aloud. Next, he can ask Claude `What skills are available?` and verify that the skill appears in the answer. Finally, he can rephrase the request to match the description more closely and see whether Claude picks the skill up. Tomás adds "clean", "tidy" and "survey export" to the description.